A hobbyist building a birdwatching logbook wants Claude Mythos Preview to sweep fifty sighting feeds in one go and surface only rare species. Right now each feed costs a separate model turn. The hobbyist has a Microsoft Foundry account and assumes the work can happen there.

Programmatic tool calling provides the sweep: Claude writes code that calls the feed tool inside a code execution container and filters the results before they enter its context. For Claude Mythos Preview, the only platform listing the feature is the Claude API. Microsoft Foundry (hosted on Anthropic), Claude Models on Google Cloud (Anthropic managed) and Claude Platform on AWS do not list that model for it.

The hobbyist therefore sends Messages API requests on the Claude API with model `claude-mythos-preview` and the code execution tool at version `code_execution_20260120` or later.